**Fixing "Agent would be spawned with zero tools" in Claude Code**

The "Agent would be spawned with zero tools" error means that no entry in a Claude Code subagent's `tools` list matched a usable tool. The general fixes are these:

* Check each entry the error names against the tools available to subagents, and correct it.
* Remove entries for tools the session doesn't have, such as MCP tools from a server that isn't connected.
* Delete the `tools` field entirely, which gives the subagent every tool available to subagents.